**My test call through a Claude Enterprise MCP tunnel on Docker Compose logged a 202. I assumed only 200 counts as success, so is something half broken?**

Nothing is broken, because `202` counts as a pass just as `200` does. The evidence is a `request completed` line in the log of `mcp-proxy`, the tunnel stack's proxy, with `status` set to `200` or `202` at the time of the request. Confirm two details before you call it done. The line's `request_host` field should show your connector's hostname, and the line should date from the moment the member asked Claude to use the tool. If both hold, the tunnel works.